An orchestra's rehearsal planner relies on a Claude agent whose instructions say to read musician availability from `/data.csv`. The spreadsheet is uploaded, but the developer has not yet placed it at that location for the agent's run.

In Claude Managed Agents, that placement is a mount, declared when the session (one run of an existing agent) is created. With the Anthropic Java SDK's `client.beta()` namespace, build a `BetaManagedAgentsFileResourceParams` with `.fileId(file.id())` and `.mountPath("/data.csv")`, then hand it to `.addResource(...)`. The call sits on the same `SessionCreateParams` builder that names the agent, the environment and the async tools setting.

```java
var session = client.beta().sessions().create(SessionCreateParams.builder()
    .agent(agent.id())
    .environmentId(environment.id())
    .asyncTools(BetaManagedAgentsSessionAsyncToolsEnabledParams.builder().build())
    .addResource(BetaManagedAgentsFileResourceParams.builder()
        .fileId(file.id())
        .mountPath("/data.csv")
        .build())
    .build());
```

Here `file` comes from `client.beta().files().upload(...)`, while `agent` and `environment` were created earlier. Agents are persistent, so the planner stores the agent ID and reuses it.